**Centralized deployment of Claude Desktop on macOS**

Claude Desktop is Anthropic's desktop app for Claude. An organization on a Team or Enterprise plan does not have to leave installation to each employee, because its administrators can deploy the macOS app automatically and manage installations and updates from one place.

The macOS app comes in two installation formats. The `.pkg` file is a standard macOS installer package, and the `.dmg` file offers drag-and-drop installation.

Two default behaviors shape the deployment. Claude Desktop installs to `/Applications`, the system Applications folder. It also updates itself automatically when a new version is released. That updating has one exception: an administrator can disable it through enterprise policies, the settings that an organization applies to the app. An administrator who deploys the app and leaves those policies alone has therefore chosen automatic updates, while one who wants to control when new versions arrive has to turn the behavior off deliberately.

Cowork needs no deployment step of its own on a Mac. Downloading and installing Claude Desktop for macOS installs Cowork automatically, so a rollout of the desktop app is also a rollout of Cowork.

*Review questions*

1. Which plans let administrators deploy Claude Desktop for macOS centrally? Team and Enterprise.
2. Which two file formats are offered? `.pkg` and `.dmg`.
3. What stops the app from updating when a new version is released? Disabling auto-updates via enterprise policies.
4. What extra installer does Cowork need on macOS? None, since it arrives with Claude Desktop.